**Limiting how long a PHP stream may take to begin**

For a streamed Claude reply, the timeout measures one thing: the delay before the response starts. That is how `createStream()` treats it in the Claude API PHP SDK. Setting this limit for a single streaming request takes a different key than for regular calls, since a `'transporter'` entry is ignored there. The key to put in `requestOptions:` is `'streamingTransporter'`, with a value like this (`GuzzleClient` being `GuzzleHttp\Client`):

```php
'streamingTransporter' => new GuzzleClient(['timeout' => 5.0, 'stream' => true])
```